Waits of 2s, 4s and 8s are the sample sequence given for a Zoom meeting bot's successive reconnection attempts. They follow from shifting 1 left by the attempt number minus one and multiplying by the base delay:

```cpp
int delay_ms = config.reconnect_base_delay_ms 
               * (1 << (reconnectionAttempt - 1));
```

The sleeping happens on a detached `std::thread`, which runs `attemptRejoin()` after `delay_ms` milliseconds. This is the exponential backoff used by the Zoom plugin's Meeting SDK Bot (Linux) example in anthropics/knowledge-work-plugins.